A missing or unmatched fingerprint is one case that adds an old certificate authority (CA) to the expected list in a Claude Enterprise MCP tunnel leak check. It applies to any install that has ever connected to the tunnel. If printing its CA fingerprint yields nothing, or yields a value that an Owner does not find under **Certificates** on the tunnel's page, the engineer adds the old CA's fingerprint from the team's records, with the Owner helping.